An HTTP 400 response to an attempt to enable a workload identity federation rule for a workspace is a reason to check whether the rule is archived. Archived rules cannot be enabled this way, and 400 is the status the Claude API uses to reject them. The rejection comes from Add Federation Rule Workspace, the endpoint reached with `POST /v1/organizations/federation_rules/{federation_rule_id}/workspaces`.